A lawyer reviewing a privacy gap analysis should be able to see whether a legal research tool was available. When no connector is configured or none returns results, that fact goes into the reviewer note's **Sources:** line, not into a separate banner at the top, and individual citations keep their inline `[model knowledge — verify]` tags. The connectors checked are Westlaw, an EUR-Lex or regulator-site connector, and any research MCP the firm has configured. Claude is instructed to run this check ahead of the remediation plan by reg-gap-analysis, a privacy-legal skill in Anthropic's claude-for-legal repository.